Late on a Friday, a freelance developer named Leon realizes he uploaded the wrong spreadsheet while testing his Claude integration. He has an Anthropic API key and a terminal, and he would rather not write a program to remove one file.

One curl command to the Claude API's Delete File endpoint, part of the Files API in the beta reference, does it. Leon puts the file's ID in `FILE_ID` and his key in `ANTHROPIC_API_KEY`, then runs:

```bash
curl https://api.anthropic.com/v1/files/$FILE_ID \
    -X DELETE \
    -H 'anthropic-version: 2026-10-21' \
    -H "Authorization: Bearer $ANTHROPIC_API_KEY"
```

The `-X DELETE` flag sets the HTTP method, the `anthropic-version` header carries `2026-10-21`, and the key travels as a bearer token in the `Authorization` header. On success the reply has status 200 and a JSON body containing the file's `id` and `"type": "file_deleted"`.